`--setup-schedule` is the flag that registers a recurring schedule for the `/litigation-legal:oc-status` command in Anthropic's litigation-legal plugin (the Litigation Counsel Plugin):

```
/litigation-legal:oc-status --setup-schedule
```

When scheduled, the command runs weekly, on Monday morning. Its job is to draft status-request emails to outside counsel (OC). The plugin's scheduled-tasks integration requires an MCP server configured in the user's environment, since none is bundled.